**Q: Could someone paste a real example? I want Claude's browser tool with JavaScript execution turned on and prompt caching set.**

Put this entry in the `tools` array of a Claude Messages API request:

```json
{
  "type": "browser_toolset_20260801",
  "configs": {
    "javascript_exec": { "enabled": true }
  },
  "cache_control": { "type": "ephemeral" }
}
```

The `type` declares the browser use client toolset, a fixed set of Anthropic-defined member tools that your application executes. There is no `name` field. `configs` is keyed by member name, and here it enables `javascript_exec` while omitted members keep their defaults. `cache_control` sets the prompt-cache breakpoint and belongs on the entry, never inside a member's config. Leave `cache_control` off if the members use `defer_loading`. No beta header is required.